# Present but not in effect: instructions and skills in Claude Code

A file can exist in the right folder and still not shape what Claude does in a Claude Code session. The explanation is often when the file loads, which agent receives it, or who is allowed to trigger it.

`CLAUDE.md` files hold project guidance such as conventions and build commands. One placed in a subdirectory is loaded on demand, not when the session starts, so its instructions may seem ignored. Asking Claude to read another file in that subdirectory brings the subdirectory's `CLAUDE.md` in.

Subagents, the agents to which the main conversation delegates work, differ in what they load. The built-in Explore and Plan agents skip `CLAUDE.md` at startup, so any instruction they must follow has to be repeated in the prompt that delegates the work. A custom subagent loads `CLAUDE.md` just as the main conversation does, unless its definition sets `omitClaudeMd`. If a subagent with that field ignores the project's instructions, delete the field. For a custom subagent without it, write the critical instructions in the body of the agent file, since that body becomes the agent's system prompt.

Skills show a similar gap between being listed and being used. A skill that appears in `/skills` may never be invoked for either of two reasons: its frontmatter contains `disable-model-invocation: true`, or its description does not match the wording of the request. The badge in `/skills` helps to tell them apart, because a "user-only" label means Claude will not trigger that skill on its own.